bunq, Europe's second-largest neobank, uses Claude to investigate complex banking issues autonomously. According to Anthropic's bunq customer story, Claude plans and executes multi-step investigations for failed payments, transaction disputes and account issues. bunq also uses Claude to process documents with image recognition, which lets the bank handle receipts and verify documents automatically.